The Claude Ultra plan is a paid Claude subscription from Anthropic for individual consumers. It is meant for one person using Claude, and it includes 10 times the Pro plan's usage every week. An organization that wants to use Claude with a team should look at the Team and Enterprise plans instead, because Ultra is an individual plan.